Dynamic Client Registration lets Model Context Protocol (MCP) clients obtain OAuth client IDs without user interaction. It was deprecated as of MCP protocol version `2026-07-28`, through PR #2858. New implementations should use Client ID Metadata Documents instead, in which the client ID is an HTTPS URL pointing to a JSON document of client metadata. Dynamic Client Registration remains available for backwards compatibility with authorization servers that do not support Client ID Metadata Documents.